Once a credential helper script is configured in Claude Desktop on 3P (third-party), three further settings cover its timing and refresh. Whether the helper is re-run for a silent refresh is governed by `inferenceCredentialHelperSilentRefreshEnabled`. The helper's timeout is the value of `inferenceCredentialHelperTimeoutSec`, and its TTL (time to live) is the value of `inferenceCredentialHelperTtlSec`. TTL and timeout are separate keys. All three sit in the Connection category and are badged as working with the Admin Console.